**The resource gap in alternative investment management**

Alternative investment managers need to perform sophisticated financial analysis at institutional scale, yet they operate with lean teams. BlueFlame AI, a financial services company whose platform runs on Claude, serves this group. Henry Lindemann, its COO and co-founder, called these clients "businesses with institutional expectations" and noted that some may have 50 people managing a very significant pool of capital.

The shortfall lies in engineering rather than in financial skill. BlueFlame's CTO, Ed Chu, put it this way: "Our clients are very sophisticated in terms of finance and analytics, but they often don't have in-house development teams." The gap shows when such a team faces vast amounts of unstructured data. A private equity deal room, the collection of documents gathered for a deal, is one example. Working through it calls for enterprise-grade tools that don't demand technical expertise from the user.

BlueFlame's platform answers with five capabilities. It processes deal room documents automatically, compares hundreds of companies at the same time, extracts and analyzes key performance indicators (KPIs) across a whole portfolio, generates tailored investment insights, and provides comprehensive automation of due diligence, the investigation that precedes an investment.

Lindemann argued that the effect goes beyond efficiency. "This isn't just about saving time—we're enabling analysis that was economically unfeasible before," he said. He added that clients know what they want from their data but don't always know all the questions to ask, and that BlueFlame helps them "discover both questions and answers."